**Unsupported settings in a `model` update**

An unsupported setting in a `model` update causes Claude Managed Agents (beta) to reject the request. The `model` field can carry `effort`, `speed` and `inference_geo` next to the model ID, and if the new model doesn't support a setting you include, the API returns a 400 error and leaves the agent as it is. Omitting a setting behaves differently, since that generally resets it.